An operations team runs a server-monitoring agent that keeps notes across sessions. One day a job dumps a log of well over a million lines into the agent's notes folder, and the developer has to decide what to send back when Claude asks to read it.

Claude's memory tool defines a recommended response. When the `view` command targets a file with more than 999,999 lines, the client-side handler should return this error:

```text
File {path} exceeds maximum line limit of 999,999 lines.
```

The handler fills `{path}` with the requested path, for example `/memories/notes.txt`, and places the string in the `tool_result` block. A file of 999,999 lines or fewer stays within the limit and gets the regular file format, in which line numbers are right-aligned in a field 6 characters wide.